**Get Tunnel Certificate**

Get Tunnel Certificate retrieves a single certificate in Anthropic's Tunnels API. The operation is a GET request whose path holds two identifiers: `{tunnel_id}` for the tunnel and `{certificate_id}` for the certificate. The Tunnels API is in research preview, requires the beta header shown below, and may change without a deprecation period.

```http
GET /v1/tunnels/{tunnel_id}/certificates/{certificate_id}
anthropic-beta: mcp-tunnels-2026-06-22
```